The MCP Task time limit in Claude Managed Agents (beta, sessions with async tools) is 24 hours. It caps how long a call can stay open after an MCP server runs it as an MCP Task, meaning a call allowed to exceed the usual MCP tool limit. On reaching the limit, Anthropic's server closes the call with an error result. It does not ask the MCP server to cancel anything, so the work might still complete there.